# Decision guide: where does Claude's finding go?

In Stage 6 (Maintain) of Anthropic's AI-native SDLC playbook, published August 21, 2026, work reaches Claude from metric breaches, security scans and team channels. Much of the routing depends on size. Bounded work becomes a pull request (PR) that passes the review gate. Larger work becomes `intent.md`, the document that starts Stage 1: Plan.

**Did a monitored metric breach its control band?** A control band is a threshold in standard deviations (σ) around a rolling baseline, and the playbook's examples pair each metric with a response:

- CI test failure rate beyond 3σ: quarantine the flaky test or open a revert PR, and let the review gate decide.
- Post-deploy 5xx rate beyond 3σ with a deployment in the window: trigger the existing rollback pipeline.
- PR cycle time tripping a drift rule: write a report for engineering leadership. This case shows the harness working for a process metric as well as production ones.

**Did Claude Security, the hosted scheduled scanner, report a vulnerability?** Triage it using its confidence rating.

- To dismiss it, record a reason so that it does not return as new on the next run.
- If it is bounded, review the suggested patch in Claude Code on the Web and send it through PR review. The agent that proposed the fix has no route to approve it.
- If it is wider than one patch, such as an architectural weakness or a pattern repeated across services, write `intent.md` and begin at Plan.

**Did the request come through Claude Tag?** Claude Tag places Claude in team channels, and it also takes non-incident work when tagged on a ticket over MCP or asked in the channel. A small, well-bounded fix arrives as a PR. Anything larger becomes `intent.md`, at which point the loop starts feeding itself.